**I recreated the Docker Compose containers for our Claude Enterprise MCP tunnel. What should the proxy log say, and what if it looks wrong?**

The `mcp-proxy` log should show `mcp-proxy listening`. If that line is missing, first stop the tunnel client so that this host takes no requests:

```bash
docker compose stop tunnel-client
```

Next, correct the error. Then repeat the full recreate command rather than part of it:

```bash
docker compose stop tunnel-client &&
  docker compose up -d --force-recreate mcp-proxy tunnel-client &&
  sleep 5 && docker compose logs mcp-proxy
```

Run both from the install's deployment directory. The last part of the command prints the proxy's log again, so check it once more for `mcp-proxy listening` before moving on to the tunnel client's log.